**Footer badges in Claude Code and their limits**

Claude Code can show clickable badges in the footer below the input box. The `footerLinksRegexes` setting, which goes in user or managed settings, lists entries with `type` set to `"regex"`, a `pattern`, a `url` template, and an optional `label`. When the pattern matches turn output (tool results or Claude's own responses), named capture groups fill the `{name}` placeholders.

```json
{
  "footerLinksRegexes": [
    {
      "type": "regex",
      "pattern": "\\b(?<key>PROJ-\\d+)\\b",
      "url": "https://issues.example.com/browse/{key}",
      "label": "{key}"
    }
  ]
}
```

Several bounds apply to every entry.

*Origin.* Claude Code URL-encodes each captured value, and the finished URL must have the same origin as the literal text of the template. In the entry above, `{key}` supplies a path segment. A capture may also supply a query value, but it can't change where the link points.

*Length.* A constructed URL longer than 2048 characters is dropped.

*Scheme.* The URL must use `https`, `http`, or one of the recognized editor and workspace deep-link schemes: `vscode`, `vscode-insiders`, `cursor`, `windsurf`, `zed`, `jetbrains`, `idea`, `slack`, `linear`, `notion`, and `figma`.

*Label.* An entry without a `label` shows the text that the pattern matched. The label is truncated to 28 display columns.

*Count.* No more than 5 badges render. If the footer already holds five and a sixth issue key matches, the new badge displaces the oldest one. Running `/clear` removes the badges.